A novelist talks through unfinished plots with Claude for hours. Before connecting an outside memory service, she wants to know whether those long chats would be passed along to it.

The marketplace listing for the Configure Memory plugin answers this directly. It states that Configure gets only what its actions send, and it names three things: the facts she asks Claude to save, the words Claude searches for, and the memories she asks it to delete. The listing adds that Configure "never receives your conversations or Claude's own memory." By that account, telling Claude to remember that she writes in the present tense sends Configure that one fact, while the discussion of her chapter is not sent. These statements are the listing's own description of how Configure handles data.